With two weeks before a demo, Oluwaseun must connect a recipe catalog to an AI app. He suspects that adopting a protocol means implementing every feature on day one, and that later additions would force the app's team to release in lockstep with him.

The Model Context Protocol (MCP), version `2026-07-28`, is designed so that features can be added to servers and clients progressively. Its core supplies only minimal required functionality. Additional capabilities are negotiated as needed, including through extensions to the protocol. Servers and clients evolve independently, and backwards compatibility is maintained. Oluwaseun can start with a server that declares tool support for searching recipes, then add resource subscriptions or prompt templates later. Whatever server features he implements must be advertised in the server's capabilities.